**What the `route` function prints**

`route` is the Python function that implements routing in the Claude Cookbook recipe "Basic workflows" (December 19, 2024), a sample rather than production code. It takes an input and a dictionary of named prompts called `routes`. On each ticket it prints three things before returning the specialized prompt's response: the available routes, a "Routing Analysis" holding the model's reasoning, and the selected route.

```python
print(f"\nAvailable routes: {list(routes.keys())}")
# ... the selector call fills in reasoning and route_key ...
print("Routing Analysis:")
print(reasoning)
print(f"\nSelected route: {route_key}")
```

The printed lines make the routing decision visible ticket by ticket.